Domain owners at Anthropic are not meant to spend much time handling corrections to the company's Claude analytics agent. For that reason the data team limits the work to editing a markdown file and merging it, after which the change auto-syncs everywhere. In the June 2026 article "How Anthropic enables self-service data analytics with Claude," the team describes this edit, merge and auto-sync sequence as a deliberately boring fix path.